Immediate return and deferred delivery are two requirements for keeping a Claude Fable 5.1 lead agent working during delegation. Immediate return applies to the tool that starts a subagent: it must come back right away instead of holding until the subagent finishes. Deferred delivery applies to the subagent's result: once that result is ready, it is passed to the lead in a later `user` message. The lead also gets a separate tool that it can call to wait for a result.